On a phone app that drives a Claude Code session running elsewhere, the command menu offers `exit`, which makes little sense to show there. Kenji, who wrote the backend with the TypeScript Agent SDK, keeps a hand-written blocklist of such commands.

He can replace it with `terminal_slash_commands`, a field on `SDKSystemMessage`, the initialization message. It names the entries in `slash_commands` whose interface is bound to the local terminal, such as `exit`. The field exists so that a remote or mobile client can hide those entries from its menus:

```typescript
if (message.type === "system" && message.subtype === "init") {
  const hidden = new Set(message.terminal_slash_commands ?? []);
  const menu = message.slash_commands.filter((c) => !hidden.has(c));
}
```

The listed commands can still be sent like any other entry in `slash_commands`. The field is present only when non-empty, hence the `?? []` fallback, and it requires Agent SDK v0.3.229 or later.